**If an agent was saved without an effort level, I'd still expect `model.effort` to be filled in when `anthropic_beta_agents` reads it. True?**

True. In the Anthropic Terraform provider (public beta), `items.model.effort` on the `anthropic_beta_agents` data source is always present. When no effort was supplied, it is resolved to the per-model default at save time. Effort sets how hard Claude works on each inference call, and it is one of five levels: `low`, `medium`, `high`, `xhigh` or `max`. The schema types `effort` as Attributes and exposes each level as its own nested attribute, so the paths are `items.model.effort.low`, `items.model.effort.medium`, `items.model.effort.high`, `items.model.effort.xhigh` and `items.model.effort.max`.